**Before I hook this up: my understanding is that the Pocket Capture connector only reads data and only mine. Correct?**

That matches what the Mojo — Pocket Capture listing in the Claude marketplace states. It describes the connector as "read by default," with every tool that touches data being read-only. On scope, the listing says the connector only ever sees your own captured leads and your own setup, and never anything else. The connector can also propose new capture forms and capture points, but according to the listing those land in Pocket Capture as drafts for your review and approval, and nothing goes live without your say.